**Decision guide: should this feature go into the MVP?**

A founder who builds with agentic coding tools and is weighing one more feature can work through four questions based on Anthropic's "The Founder's Playbook: Building an AI-Native Startup." The guide counts "zero-friction scope creep" among four challenges of the minimum viable product (MVP) stage, alongside agentic technical debt, falling for false product-market fit, and being "insecure by inexperience." It names speed and judgment as the founder's prime directives in this stage.

**Does the feature fit the goal of the stage?** The guide's first goal is to turn a validated problem into a working product that real users will use. It means the smallest, most focused iteration that generates real evidence of product-market fit, not the full version with every roadmap feature.

**Is low effort the main argument for it?** The guide observes that the real cost of engineering time, the traditional forcing function against scope creep, no longer operates in the same way when adding a feature takes an afternoon instead of a sprint. Every single addition is defensible and takes little effort, yet sprawl beyond the product's original boundaries risks the loss of direction and momentum.

**What does the written scope definition say?** The guide's antidote is a document created before building begins. It describes what the product does, what it deliberately does not do, and the specific evidence from real users that would justify adding something new.

**Have users supplied that evidence?** With a scope definition in place, the decision moves away from "should we build this?" The test becomes whether a critical mass of users have said that they can't get value from the product without the addition.